**Q: I'm writing my first Claude Code plugin. Its MCP server starts fine when I load the plugin with `--plugin-dir`, but the moment I install it properly, the server fails. Same files! What changes?**

The location changes. With `--plugin-dir`, you load the plugin from its source directory. An installed plugin is copied into Claude Code's cache, so any path that works only from your source directory breaks after install.

Write paths to files inside the plugin with the `${CLAUDE_PLUGIN_ROOT}` variable. Paths that reach outside the plugin's directory, such as `../shared-utils`, are a separate problem, because they point at nothing in the cache. For those, move the shared files inside the plugin directory, or reference them through a symlink inside it.